`backgroundTasks(toolUseId?)` and `stopTask(taskId)` are methods of the TypeScript Agent SDK's `Query` object for managing background work. `backgroundTasks()` moves the running Bash commands and subagents that the turn is waiting on to the background, the same as pressing Ctrl+B in Claude Code's interactive terminal. It requires TypeScript SDK v0.2.139 or later. `stopTask()` stops a running background task, identified by its ID.

```typescript
stopTask(taskId: string): Promise<void>;
backgroundTasks(toolUseId?: string): Promise<boolean>;
```